A video-captioning team reaches Claude through Claude Models on Google Cloud (Anthropic managed). An engineer borrows a colleague's script for checking throughput ceilings, sees that it targets `https://api.anthropic.com` with an Admin API key, and assumes the check isn't possible on his team's setup.

It is possible. The script uses the Rate Limits API, and on Claude Models on Google Cloud (Anthropic managed) the endpoints that read limits can be called. Two things in the script change. The base URL becomes the platform's own base URL in place of `https://api.anthropic.com`, and the credentials become the platform's credentials in place of an Admin API key. This availability applies to the endpoints that read limits, which is what a job that checks and reports the captioning pipeline's ceilings needs.